**Worked example: four keys, two rounds of removal**

A team runs a reporting agent on Claude Managed Agents (beta) in a `limited` cloud sandbox. Their organization, Org A, runs the sessions, which makes it the session's organization. An admin has put a partner, Org B, on the list of trusted organizations, so Org B's API keys work in the sandbox. Org C is a contractor and isn't on that list.

The team searches its repository and then reviews its vault credentials:

```bash
grep -rnE 'ANTHROPIC_API_KEY|sk-ant-|claude_code/routines' .
```

Four API keys turn up:

1. Org C's key, in a script
2. Org A's key, in a config file
3. Org B's key, in an agent prompt
4. A second Org B key, stored in a vault

**Round one: the six migration steps.** The team finds the keys, checks their owners, lists the calls to move, moves them, removes other organizations' API keys, and repeats the search. Key 1 is deleted. Keys 2, 3 and 4 remain, which is the expected result: the steps spare whatever belongs to the session's organization or to an organization it trusts.

**Round two: the separate job.** Org B's trusted status got its keys through round one, yet they are still due for removal, on the same terms as Org A's key. The team moves each remaining Claude API call out of the sandbox and removes keys 2 and 3.

A teammate proposes keeping key 4 because a vault holds it. The proposal is dropped, since vault storage earns no exemption for a key from the session's organization or from a trusted one. The team removes key 4 too, and no Claude API key from any of the three organizations is left.